Release day is close, and a product lead, Dele, needs two unrelated things from one agent: a full run of a slow test suite and a set of release notes. He would prefer not to wait for the first before the second begins.

Anthropic used this very case to illustrate async tools, launched December 9, 2026 for Claude Opus 4.8 and newer models. In its example, Claude is asked to run a 20-minute test suite and write unrelated release notes. The application tells Claude that the tests are still running, and Claude moves on to write the notes instead of waiting. When the tests finish, the application sends the results, and Claude can look into any failures. The overlap works because the notes are unrelated to the tests.